A custom tool returns a link in its result, and the agent is supposed to retrieve that page next. When async tools are in use in a Claude Managed Agents session (beta, header `managed-agents-2026-04-01`), showing up in that result might not be enough for the link to qualify as a URL that appeared in the session. The feature affected is web fetch, which otherwise works alongside async tools.